Priya maintains a remote MCP server for a warehouse stock system. She signed in through her browser while testing it, and one tool still refuses her call. She wants to know what permissions she was actually given and which client identity was used.

The web client of the MCP Inspector answers this in its **Connection Info** panel. The Inspector performs the OAuth flow against remote MCP servers, and the panel reports the outcome in five items: the authorization status, the client registration type, the client ID, the granted scopes, and the access token. The registration type tells Priya how the Inspector identified itself to the authorization server, for example as a dynamically registered client. The granted scopes show what her consent covered, so she can compare them with what the refused tool needs.